Two labmates hit the same blank result on different machines. Ana launches the Claude Science desktop app on her Mac and nothing opens. Tunde runs `claude-science serve` on his Linux workstation, and no browser tab appears.

The app is a local application with no public URL, so each of them has to reach it through the application itself. Ana clicks **Claude Science** in the Dock, or opens it from the **Applications** folder. Tunde copies the local URL printed in his terminal into a browser on the same machine. He can also print a fresh one:

```bash
claude-science url
```

Both fixes concern the old desktop app, which has closed. Access ended on December 16, 2026 (January 8, 2027 for Enterprise), and Claude Science is now in Claude.